Users who need to check an answer drawn from the web can do so directly when the answer points back to the material behind it. Anthropic regards that ability as especially valuable in sensitive use cases, where accuracy and accountability are required. It stated on May 7, 2025 that citations to source materials come with every web-sourced response produced through web search on the Anthropic API.